Mei, a freelance translator joining an agency project, has just installed the team-memory plugin that the agency uses with Claude. She has a short break before a call and no idea how to sign in or what the tool offers.

The plugin is KoalaFix, from the Claude marketplace on claude.com, and it includes a skill named `start` for this moment. The `start` skill connects KoalaFix and shows what it does, in about a minute by the listing's description. Its stated uses include a user who has just added or installed KoalaFix, and a user who asks how to start, set up, connect or sign in to KoalaFix.

Mei fits both cases: the installation is fresh, and her question, "How do I sign in to KoalaFix?", is one that the `start` skill is meant to handle.